Each tool in Kofi's inventory MCP server opens with a stack of hand-written `if` checks: is the string empty, is the number too large. He suspects there is a tidier way.

The quality checklist in the mcp-builder skill's Python MCP guide, from anthropics/skills, requires all tools to validate input with a Pydantic `BaseModel` using `Field()` definitions. Pydantic is the validation library that FastMCP integrates. Every field needs an explicit type, a description and constraints, and the model then handles validation so no manual checks are needed. The guide's example fields show the shape:

```python
class ServiceToolInput(BaseModel):
    param1: str = Field(..., description="First parameter description (e.g., 'user123', 'project-abc')", min_length=1, max_length=100)
    param2: Optional[int] = Field(default=None, description="Optional integer parameter with constraints", ge=0, le=1000)
```

Kofi's empty-string check becomes `min_length=1`, and his upper bound becomes `le`.